An AWS-based team that wants Claude spans in its observability platform reaches the Claude Console by signing in through the AWS Console, and adds a destination (the endpoint and authentication settings for span delivery) from there. That sign-in route applies to Claude Platform on AWS. The same tracing capability is also offered on the Claude API and on Claude Models on Google Cloud (Anthropic managed). The capability is OpenTelemetry export, and its status on all three platforms is stable.